**Q: First time building an evaluation for an MCP server. Is there a short list of advice on doing it well?**

Anthropic's mcp-builder skill has one: its MCP Server Evaluation Guide gives seven tips for quality evaluations.

1. Think hard and plan ahead before you generate any tasks.
2. Parallelize where the chance arises, which speeds things up and manages context.
3. Keep to realistic use cases that humans would actually want to accomplish.
4. Write challenging questions that test the limits of the server's capabilities.
5. Keep answers stable by using historical data and closed concepts.
6. Verify the answers by solving the questions yourself with the MCP server's tools.
7. Iterate and refine as you learn from the process.